**I ran a scripted `claude -p` job, then typed `claude -c` to pick it up and got an older conversation. Isn't `-c` supposed to grab the latest one?**

It loads the most recent conversation in the current directory, with exclusions. In Claude Code, `--continue` (short form `-c`) skips sessions created with `claude -p` or the Agent SDK, and it also skips sessions whose first prompt was `/loop`. Your scripted job fell into the first group.

To include those sessions, combine the flag with `-p`:

```bash
claude -p --continue "query"
```

Plain `claude --continue` does count finished background sessions, as well as sessions that added the current directory with `/add-dir`, so either kind can be the conversation it loads.